Awaiting `stream.final_message()` in the Claude API Rust SDK produces the complete message for a streamed request. It is used on a stream created with `accumulate()`, the call that makes the stream build that message. The returned value includes usage, such as `message.usage.output_tokens`.

```rust
let mut stream = client.messages().create_stream(params).accumulate().await?;
while let Some(event) = stream.try_next().await? {
    if let Some(text) = event.text_delta() {
        print!("{text}");
    }
}
let message = stream.final_message().await?;
println!("\n{} output tokens", message.usage.output_tokens);
```

The last line prints the output token count below the streamed text.